Helping Anthropic understand usage patterns takes one extra header from developers who build integrations with Claude Platform's beta Usage and Cost Analytics API. A tool that pulls token counts or cost figures through the API can identify itself with a value such as `YourApp/1.0.0 (https://yourapp.com)`. Anthropic recommends sending that value in the User-Agent header.